Halfway through a tricky concurrency fix, Jun sees that the task is harder than it looked and wants Claude to put more effort into this one turn. He is in Claude Code's interactive terminal, using Opus 5.5 through Anthropic's API.

Typing the keyword `ultrathink` does this. Claude Code 2.1.311 (October 26, 2026) changed the keyword, in the interactive terminal, to run its turn at xhigh effort on Opus 5.5, Sonnet 5.5, Haiku 5.5 and Fable 5.1 through Anthropic's API. Typed while Claude is already working, it raises the rest of that turn, so Jun can send it mid-task. The release also changed the rainbow coloring on the word to appear only where the keyword can raise effort. It does not appear when the word is quoted or is part of a file path such as `notes/ultrathink.md`.